**Q: Does Claude Academy's work collection ever get you to give Claude an actual job, or is it only setup?**

It does include that. Besides the setup step, Claude Academy's "claude-for-work" collection (academy.claude.com/collections/claude-for-work) has a step named "Hand off a whole task." The prompt for it reads "Try it on something real. Pick one:", so you select a single option and apply it to something real. This step is separate from the collection's "Set up your everyday tools" step, where the choice is between working in a spreadsheet with Claude and making a slide deck. If handing over a complete task is what you want to practice, look for "Hand off a whole task."